A courier dispatcher keeps a terminal open all day and types quick questions into a command-line helper that a colleague wrote in Python. The helper waits for Claude's whole answer before printing anything, and it knows nothing about current conditions outside.

Both problems are solved by one pattern in the Anthropic Python SDK: open `client.messages.stream()` as a context manager, list the web search tool in `tools`, and loop over `stream.text_stream`, which yields the reply's text piece by piece.

```python
client = anthropic.Anthropic()

with client.messages.stream(
    model="claude-opus-5-6",
    max_tokens=1024,
    tools=[{"type": "web_search_20250305", "name": "web_search", "max_uses": 5}],
    messages=[
        {"role": "user", "content": "What is the weather like in New York City today?"}
    ],
) as stream:
    for text in stream.text_stream:
        print(text, end="", flush=True)
```

Passing `end=""` keeps the fragments from Claude Opus 5.6 on continuous lines, and `flush=True` pushes each one to the terminal immediately.